Model Context Protocol (MCP) client configuration files live at a known, predictable place on disk, which makes them a poor spot for a long-lived secret written in plaintext. A local MCP server still needs its credentials from somewhere. If the client is able to reference the operating system's secret store, prefer that: for example Keychain on macOS, Credential Manager on Windows, or the freedesktop Secret Service on Linux.